**Stages of a streamed, tool-using Claude API request in the Claude SDKs**

The CLAUDE.md contributor file of anthropics/anthropic-sdk-typescript, the official TypeScript SDK for the Claude API, gives shared SDK rules for each stage of a stream. An accumulator is the code that assembles the stream's events into a message.

**The response opens.** Streaming follows a 200 response. Any `error` event arrives after that 200, so it never gets the error class for a status or for a code, and the `error.type` inside the event is what tells such failures apart.

**Content blocks start.** Some blocks need nothing more than their `content_block_start` event: `redacted_thinking`, server-tool results and MCP tool results are complete at that point. Compaction works differently, arriving as a placeholder followed by a single delta. Since new block types keep appearing, CLAUDE.md says to default to passing a whole block through.

**A `message_delta` is applied.** The accumulator updates a field only if the event includes it. Leaving a key out preserves the earlier value, while including it overwrites that value, even when the new value is an empty list. Usage counters set to `null` are handled as omitted.

**A tool runs and fails.** The tool runner, exposed through the hand-written `toolRunner()` in `src/resources/beta/messages/messages.ts`, does not treat a failure inside a tool as a failure of the SDK. It sends the failure back to the model as an `is_error` tool result.